Before she connects any account to Claude, Yuki, a retired surveyor, likes to read through everything the connection includes. Her two practical questions are simple: can it tell her how much she has on Coinbase, and can it show her the fees?

The Coinbase connector for Claude lists 14 tools, which are the named functions it makes available in Claude. Two of them match her questions directly: `coinbase_balance` goes with checking balances, and `coinbase_fees` goes with checking fees. The list also includes `coinbase_agent_controls_get`. Those three stand apart from the larger groups, since the other eleven tools are three for orders, two for portfolios and six for products and market data. Yuki can read the full list on the Coinbase page of the Claude marketplace on claude.com, which also states that the connector's access is read-only.